**One question, no session, on Agent SDK 0.2.x**

Asking a single question and awaiting a single result, with no session to maintain, had a dedicated function in the V2 API of the TypeScript Agent SDK:

```typescript
const result = await unstable_v2_prompt("What is 2 + 2?", { model: "claude-opus-4-7" });
if (result.subtype === "success") console.log(result.result);
```

The `subtype` check guards the read of `result.result`. The function, `unstable_v2_prompt()`, is imported from `@anthropic-ai/claude-agent-sdk` and is present only up to 0.2.x, because version 0.3.142 deleted it.